A language tutor is finishing a lesson video that needs two last steps, captions and a higher-resolution export. Unsure which comes first, she holds off on both in case the wrong order forces her to redo the work.

The QuickDesign skill leaves this choice open. It notes that subtitle post-processing can run either before or after the Topaz upscale, `topaz-video-upscale`, and that the order doesn't matter. The tutor can add subtitles to her joined video and then upscale it, or upscale first and subtitle afterwards. The skill does fix a different ordering: the upscale runs once, after the final concat that joins the segments into one file. For the subtitle step itself, the skill's Topaz page points to `../references/auto-subtitle.md`.